# Questions about hooks and plugin calls under a managed `toolPolicy`

These answers apply to Claude Desktop on 3P (third-party), where each `managedMcpServers` entry can include `toolPolicy`, an object of tool names and approval values (`allow`, `ask`, `blocked`).

**Can a plugin's code call a tool without anyone approving it?**
Yes, when the tool is marked `allow` or is missing from the policy. Some built-in write tools are an exception, as they ask by default. To stop plugins' own calls on third-party, set the tool to "Always ask" or "Blocked". That control does not extend to calls to SSH hosts.

**A hook stopped working after the policy was tightened. Why?**
A `blocked` tool can halt a hook that depends on it. SSH sessions are stricter: anything short of `allow` on the exact tool name can halt it, so a wildcard such as `read_*` is not enough. Hooks may therefore need their tools set to "Always allow".

**If the hook is stopped, is the guarded action stopped as well?**
Not necessarily. Whatever the hook was guarding can still run, so blocking a hook's tool can remove a check while leaving the action available.

**An `allow` on a plugin server seems to be ignored. What is different?**
Claude Code may be the one running that server, as it does for some plugin servers. In that case `allow` takes effect only from an entry with `transport: "policy-only"` or from `orgPluginSettings`. Claude Code managed settings also usually prevail when `parentSettingsBehavior: merge` is not in use.

**Can `toolPolicy` stop hooks on servers that Claude Code runs?**
No value does so there, nor to SSH hosts.